A graduate student maintains lab software that mixes a web front end with analysis scripts. He doubts that any advisor tool will understand what kind of project he has, and he wonders whether he must describe his stack in detail before getting useful suggestions.

The Claude Code Setup plugin works out the project type itself. It examines three kinds of evidence: package.json, language files and the directory structure. Claude Code Setup then generates targeted suggestions for Claude Code automations based on the specific tech stack that it found. To start, the student enters a prompt such as "help me set up Claude Code". The plugin reads those files and folders in read-only mode, changing nothing, and ties its recommendations to what his repository contains.